**Connecting your own browser or desktop automation to Claude**

If you already have automation that drives a browser or a desktop, you do not need to write the tool loop yourself in Python or TypeScript. Your part is a subclass with one method for each tool. The Claude SDK's part is running the loop, running the approval callback you supply, and applying the URL and file policies you define for the browser. This comes from the beta classes for the browser use and computer use tools, added in TypeScript SDK 0.132.0 and Python SDK 1.12.0.